**Worked example: reviewing and extending a Meta ad account with Meta Ads by OG**

A marketer at a small shop advertises on Facebook and Instagram and wants to review current results and prepare a new campaign. The marketer uses Meta Ads by OG: Facebook & Instagram Ads, a Claude marketplace plugin that links a Meta ad account to Claude. Each step below relies on a capability that the plugin's listing claims.

1. **Connect the account.** The marketer adds the plugin to Claude and connects the shop's Meta ad account, which is what allows its Facebook Ads and Instagram ads to be run from Claude.

2. **Read the results.** The listing offers live performance reports broken down by age, by country and by placement. The marketer asks for all three breakdowns.

3. **Look for trouble.** According to the listing, the plugin shows where ads cost more and where ads were rejected. The marketer asks about both, and also has the plugin check the shop's Meta Pixel.

4. **Adjust what exists.** Budgets, audiences and creatives can be managed through the plugin. The marketer decides to lower one budget. Because the listing states that account changes show a preview first, the marketer expects to see the proposed change before it applies.

5. **Build something new.** The marketer asks Claude to create a campaign with an ad set and an ad, all three of which the listing names as things the plugin can create. New campaigns start paused, according to the listing, so the marketer expects this campaign to be paused when it first appears.